**Image compression: latency benefit and artifact risk on the Claude API**

Image compression in a lossy format, meaning JPEG or WebP in lossy mode, makes Claude API requests smaller, and smaller requests can arrive with less latency. The cost is artifacts that can hurt how well a model such as Claude Opus 5.6 performs on the picture. Applying several compression passes raises that risk in particular, and heavy JPEG compression can leave text difficult to read. Whether the chosen settings fit the task is confirmed by inspecting the very images that go to the API.